**Why Claude does not remember your last request**

The Anthropic API is stateless, meaning that nothing from one request carries over to the next. Neither the API nor Claude stores messages or conversation history. Every call is completely independent, and Claude answers it with no memory of earlier exchanges.

A short experiment shows the consequence. A developer sends Claude the question "What is quantum computing?" and receives a good answer. The developer then makes a second request that contains only the words "Write another sentence". A person reading both messages would see at once that the second refers to the first. Claude, however, receives only the second message, so it has no idea which topic is meant and writes a sentence about something completely random.

A multi-turn conversation is a series of exchanges in which later messages depend on earlier ones. Because the Anthropic API keeps no record of those exchanges, the conversation state, which is the record of everything said so far, is the responsibility of the developer's own application. That responsibility has two parts:

1. The code manually maintains a list of all messages in the conversation.
2. The code sends that complete message history with every request.

Both parts are needed. A list that sits in the application but is never sent gives Claude nothing to work with, and a complete history cannot be sent unless the application has been collecting it. When Claude appears to remember an earlier turn in an application built on the Anthropic API, it is reading that turn again in the current request.